**Backing up artifact contents in Claude**

A user who wants the actual text of an artifact, its files, its comments, its earlier versions, or files uploaded to it should not count on the Claude data export, which provides only links and listing details. The same holds for an artifact's saved data, with one caveat. Finding saved data in an export is still possible for now, because Anthropic's removal of it from exports may not have reached that user yet.